New to C#, a former Python programmer has joined a company that makes scheduling software for dental labs. His habit is to write each Claude API call in Python in his head and then reshape it until the compiler stops complaining. It is slow, and he is never sure that the result is the intended form.

Working C# is already available. Every Anthropic SDK repository on GitHub has an `examples/` directory of runnable programs, and these are the reference for exact per-language syntax. That holds for all eight SDKs: Python, TypeScript, Java, Go, Ruby, C#, PHP and Rust.

His repository is `https://github.com/anthropics/anthropic-sdk-csharp`. He starts from the C# example closest to his task and adapts it. One exception applies across the set: the Rust repository's examples do not include refusal fallback (the `fallbacks` examples).